Claude Science is a set of plugins and interactive viewers inside Claude. Researchers use it in a chat to analyze data, search the literature, and explore their results. It previously existed as a standalone Claude Science desktop app, but that app has closed and the product has moved into Claude, where it is available to turn on. People who used the old desktop app can add their work to Claude at claude.ai/move-claude-science.